The Investment Banking Plugin in Anthropic's anthropics/financial-services repository includes nine skills, sorted into three categories. Deal Materials has five: cim-builder, teaser, process-letter, buyer-list, and datapack-builder. Presentations has two: strip-profile and pitch-deck. Transaction Support also has two: merger-model and deal-tracker. The "cim" in cim-builder stands for Confidential Information Memorandum.